**Three basic multi-LLM workflows in the Claude Cookbook**

A multi-LLM workflow is a program that solves one task with several calls to a large language model (LLM) instead of a single call. Anthropic's Claude Cookbook covers three such patterns in the Python notebook "Basic workflows", which was published on December 19, 2024 in the Agent Patterns category. All three spend extra cost or latency in exchange for potentially better performance on the task. The improvement is a possibility and is not promised.

*Prompt chaining* breaks a task into subtasks that run in sequence, and every step builds on what the earlier steps produced. The notebook illustrates it with structured data extraction and formatting.

*Parallelization* hands independent subtasks to multiple LLMs so that they are processed concurrently. Its illustration is a stakeholder impact analysis.

*Routing* looks at the characteristics of an input and dynamically picks a specialized LLM path for it. Customer support ticket handling serves as the example.

The patterns differ in how the calls relate to each other. A chained call depends on the output of the call before it. Parallel calls do not depend on one another at all. In routing, one call decides which prompt handles the input.

Each pattern is written as one short Python function, named `chain`, `parallel` and `route`. These functions are sample implementations intended to show the core concepts, and the notebook states explicitly that they are not production code.